A legal operations manager has three documents on his desktop: the firm's NDA playbook, its standard mutual NDA template and its list of unacceptable terms. He wants Claude to review agreements the firm's way but doesn't want to write the setup by hand.

Claude can draft the setup for a Project, the Claude feature that keeps context available across conversations. He uploads the three documents and makes two requests. First, he asks Claude to analyze them and write a review standards guide capturing the firm's voice, tone and structure, as a professional reference document to upload to Project knowledge. Second, he asks for project instructions to paste into the custom instructions field, telling Claude to consult that guide and apply the firm's approach. The guide holds the standards, and the instructions direct Claude to use them during each review.